Two identifiers refuse to match, and a newsroom's operations engineer is confused. She copied a channel's ID from Slack and compared it with what Terraform reported for the channel her Bundle is attached to. The two are different identifiers by design. In the `anthropic_beta_claude_tag_bundle_target` data source of the Anthropic Terraform provider, the read-only `slack_channel_id` attribute identifies the Slack channel the Bundle is attached to and starts with `slch_`. It is the channel object's `id`, not Slack's `channel_id`.

```hcl
data "anthropic_beta_claude_tag_bundle_target" "desk" {
  bundle_id = "capp_..."
  target_id = "btgt_..."
}

output "channel_object_id" {
  value = data.anthropic_beta_claude_tag_bundle_target.desk.slack_channel_id
}
```

To confirm she has the right channel, she compares `slack_channel_id` against the channel object's `slch_` identifier and leaves Slack's own `channel_id` out of the comparison.